A chat product whose users shouldn't wait on Claude fast mode capacity can accept slower output instead. On a rate limit error, it resends the same request minus `speed: "fast"`, and the answer comes at standard speed. If the product runs on Claude in Microsoft Foundry, speed is fixed by the deployment, so the second attempt must target a standard model deployment rather than the `-fast` one. Both routes are forms of falling back to standard speed.